**What are we supposed to do when attackers are using a bug and there's no patch yet? Is that even common?**

VulnCheck found that nearly 29% of the vulnerabilities first known to be exploited in 2025 were under attack on or before the day their CVE was published. Anthropic Cybersecurity Lead Michael Moore cited that finding in "Seven security projects for defenders to start now" (December 18, 2026) when warning that sometimes no patch will exist. His advice is to decide ahead of time which mitigations you can apply within hours, such as disabling a feature, restricting access, or taking a system offline. He also recommends asking vendors how quickly they ship fixes and writing their answers into your contracts.